**Where do hooks, skills, and MCP fit in how Claude Code runs?**

*I'm about to customize my setup and want a mental model. Are these separate systems bolted on the side, or is there something tying them together?*

What ties them together is the agentic loop. That is the cycle Claude works through for each task in Claude Code: gather context, take action, verify results, and repeat until done.

Most of the extension points in Claude Code plug into specific phases of that loop, and hooks, skills, and MCP are among them. A useful way to think about a customization is therefore to ask which phase of the cycle it attaches to. Note the word "most": the pattern covers the majority of extension points and isn't a rule for every one.